Drug discovery questions often turn on which drug-like molecules are bioactive, which biological targets they act on, and how strong the measured activity is. EMBL-EBI keeps that information in a repository that is curated by hand, the ChEMBL database. A researcher who wants Claude to work from this data can use the ChEMBL connector, which is built on Claude's support for remote connectors and opens the database to Claude.